**Finding answers in workspace records and history**

"Which customers asked for the features we shipped last month?" is a question a team might want answered from its own workspace. Records, documents, comments and activity history in Fibery are the four places Claude searches to respond to plain-language questions like this one, and answers worth keeping can become live reports. Fibery describes this ability in the Claude marketplace listing for the Fibery plugin.